Where does the cache breakpoint go when a request ends with two one-turn system notes? It goes on the final `tool_result` block of the user message before them, not on the notes. Below are the last three entries of a Claude Messages API agent loop. Both notes reach the model in the order shown, while a reminder appended after the previous round's tool results is cleared by this user message and sends no text. These are turn-scoped system messages, in beta with the `mid-conversation-system-clear-at-2026-08-21` header.

```json
[
  {
    "role": "user",
    "content": [
      { "type": "tool_result", "tool_use_id": "toolu_02", "content": "..." },
      {
        "type": "tool_result",
        "tool_use_id": "toolu_03",
        "content": "...",
        "cache_control": { "type": "ephemeral" }
      }
    ]
  },
  { "role": "system", "clear_at": "next_user_message", "content": "Request independent reads in one turn." },
  { "role": "system", "clear_at": "next_user_message", "content": "The shell exited with status 137." }
]
```